Marco is adding request logging to a podcast show-notes generator. He assumes that he must build an elaborate wrapper class that holds a reference to the network layer and knows which other wrappers exist.

With the Anthropic SDK, a middleware (code that runs before a request is sent and after the response arrives) can be written as a function. Its parameters include two things: the outgoing request and the next handler. The next handler is the next middleware in the chain. For the last middleware, the next handler sends the request with the HTTP client.

In the Python SDK:

```python
from anthropic import Anthropic

def log_url(request, call_next):
    print(request.url)
    return call_next(request)

client = Anthropic(middleware=[log_url])
```

Here `log_url` is the only middleware, so `call_next` sends the request over HTTP. If Marco registers a second middleware after it, `call_next` leads to that function, and `log_url` stays unchanged.